**Confirming from the terminal which header carried the key**

To see how the `ant` CLI sent your Claude API key without printing the key itself, look at the request log. Under API version `2026-10-21` (CLI 2.0.0) it reads `Authorization: Bearer <REDACTED>` at the spot that previously read `X-Api-Key: <REDACTED>`. Both key sources behave alike: the `ANTHROPIC_API_KEY` environment variable and a key piped to `--api-key-stdin` go out as bearer tokens. The flag that produces this log is `--debug`.